Out of habit, a TypeScript developer types `maxWaitSeconds`. He is building a language-learning app whose tutor records a custom audio lesson, which takes minutes, and he wants the tutor to keep quizzing the student in the meantime.

Async tools on the Claude Messages API are the right feature, but the casing matters. In the TypeScript SDK, the fields of the wait tool and the `tool_result` block keep the API's snake_case, whereas the client's retry option is camelCase:

```typescript
const client = new Anthropic({ maxRetries: 10 });

const tools: Anthropic.ToolUnion[] = [
  { type: "wait_20261101", name: "wait", max_wait_seconds: 600 },
];

const first: Anthropic.ToolResultBlockParam = {
  type: "tool_result",
  tool_use_id: id,
  content: "Started recording the lesson.",
  status: "running",
};
```

The lesson tool joins the same array with its definition unchanged. The running block goes out immediately, and a second `tool_result` for that call follows with the finished lesson. A block with `status` can't also have `is_error`.